**`claude plugin eval` before Claude Code v2.1.283 and old git versions**

`claude plugin eval`, the Claude Code command that scores a plugin against test cases, had no git version check before v2.1.283. On a git older than 2.31, those earlier builds ran the suite while the repository's git hooks, credential helpers and similar programs stayed enabled, because such a git ignores the environment configuration meant to switch them off. Both versions can be checked from the shell.

```bash
claude --version
git --version
```